Accepting or rejecting an extracted value without going back to re-read the clinical note is possible when the note's exact words are shown beside the value. A reviewer who sees the value J44.1 next to the quote "COPD with acute exacerbation" can judge that row directly. The example comes from the sample review table of clinical-note-extract, a skill in Anthropic's healthcare plugin (GitHub repository anthropics/healthcare), and the column that carries such quotes is named span.